A backup knows nothing of what was deleted after it was taken. So when self-hosted Claude Managed Agents is rolled back with a restore, on a release that has workload authorization grants (the beta feature for per-agent OAuth access tokens), the operator makes every one of those later deletions once more. A second repeat concerns agents that had been cut off from an MCP server: for them, the operator redoes the steps to stop an agent's access.